After each network hiccup, an esports tournament's bracket commentary posts a few lines twice. The TypeScript service reads the agent's past events and then follows the live feed, and some events arrive through both.

The fix for a Claude Managed Agents reconnect is a single set of IDs shared by the two loops. The history loop records every processed event and handles it. The live loop handles an event only when its ID is absent, recording it at that moment. Here `handle` is the service's own posting function:

```ts
const seenEventIds = new Set<string>()
const stream = await client.beta.sessions.events.stream(session.id)

for await (const event of client.beta.sessions.events.list(session.id)) {
  if (!event.processed_at) continue
  seenEventIds.add(event.id)
  handle(event)
}

for await (const event of stream) {
  if (!('id' in event)) continue
  if (!seenEventIds.has(event.id)) {
    seenEventIds.add(event.id)
    handle(event)
  }
  if (event.type === 'session.status_terminated') break
  if (event.type === 'session.status_idle' && event.stop_reason.type !== 'requires_action') break
}
```

The set gates only `handle`; the two exit checks run for every event that has an ID.